**Getting Claude's final answer after all tool calls finish (Python)**

An application that wants the finished reply can let the Anthropic Python SDK run the whole tool loop in one expression. It passes `model`, `max_tokens`, `messages` and a `tools` list of function objects, here two calendar functions already decorated with `@beta_tool`. Afterward it filters the returned message's content for text blocks.

```python
final_message = client.beta.messages.tool_runner(
    model="claude-opus-5-6",
    max_tokens=1024,
    tools=[create_calendar_event, list_calendar_events],
    messages=[{"role": "user", "content": "Check what I have on Monday, March 30, 2026."}],
).until_done()

for block in final_message.content:
    if block.type == "text":
        print(block.text)
```

The method that completes the loop and hands back that last message is `.until_done()`, chained onto the beta call `client.beta.messages.tool_runner()`.